The assertion denial response in Workload Identity Federation (WIF) on Claude Platform never varies. An assertion is the identity provider's JWT that a workload submits for an Anthropic token, and every refusal of one carries status `401`, error `authentication_error` and the message `Authentication failed`, whichever check failed. Anthropic designed it this way on purpose. Errors that changed with the failed check would let a caller probe how a federation rule is configured.